**One connector and two skills for tinysend**

Reaching tinysend newsletters from Claude involves a connection to the address `mcp.tinysend.com`, which a connector provides. Two skills accompany that connector: `tinysend-onboarding`, for getting started, and `tinysend-newsletters`, for work on newsletters, issues, drafts and subscribers. All three come packaged in the Claude marketplace plugin named Tinysend, whose connector shares the plugin's name.